`client.beta().agents().create` in the Anthropic Java SDK produces a Claude Managed Agents agent (beta), and that agent is persistent. The call is meant to run once. It returns an agent ID, readable as `agent.id()`, which the application stores. From then on, each `client.beta().sessions().create` call receives the stored ID, so every new session points back to the same agent definition.